**Worked example: operations data for a small online shop in the Agent SDK workshop**

A participant in the freeform breakout of Anthropic's Agent SDK workshop wants an agent that deals with incidents at an imaginary shop. She enables the `ops` tool category, which draws on three data files: `services.json`, `alerts.json` and `runbooks.json`. Each one is a JSON array. The values below come from her scenario, and the field names are the ones the category expects.

She begins with `services.json`. A service entry has a `name`, a `status`, arrays named `dependencies` and `current_alerts`, and a `last_deploy` value. The `status` takes one of three words, `healthy`, `degraded` or `down`, and she picks the middle one for checkout.

```json
[{"name": "checkout", "status": "degraded", "dependencies": ["payments"], "current_alerts": ["..."], "last_deploy": "..."}]
```

Next comes `alerts.json`, where an alert records `fired_at`, `service`, `severity` and `message`. Severity also has three permitted values: `info`, `warning` and `critical`.

```json
[{"fired_at": "...", "service": "checkout", "severity": "warning", "message": "Checkout responses are slow"}]
```

Last is `runbooks.json`. A runbook is a written procedure for handling a problem. Its ID carries the prefix `RB-`, it has a `title` and a `summary`, and its `steps` field is an array of strings.

```json
[{"id": "RB-1", "title": "Slow checkout", "summary": "What to check when checkout slows down", "steps": ["Check the payments service", "Review the last deploy"]}]
```

She then replaces the remaining `"..."` placeholders with values from her scenario and saves all three files in `02-breakouts/freeform/data`.